**Q: I assumed I'd pass an Anthropic API key to archive a Managed Agents session on Amazon Bedrock. How does the request actually authenticate?**

The reference request uses AWS credentials and contains no Anthropic API key. It signs the call to the beta Archive Session endpoint with AWS Signature Version 4 (SigV4) for the `bedrock` service. In curl, three pieces do the work:

```bash
--aws-sigv4 "aws:amz:$AWS_REGION:bedrock" \
--user "$AWS_ACCESS_KEY_ID:$AWS_SECRET_ACCESS_KEY" \
-H "x-amz-security-token: $AWS_SESSION_TOKEN"
```

The `--aws-sigv4` option names the Region and the service. The `--user` option carries the access key ID and secret access key, separated by a colon. The `x-amz-security-token` header carries the AWS session token. Add these to a POST aimed at `https://bedrock.$AWS_REGION.amazonaws.com/anthropic/v1/sessions/$SESSION_ID/archive`.